Nobody replies to Sofia's weekly ad updates. They run long in Slack, and the attached report is a grid of metrics that leaves her e-commerce team asking what to do about it.

Two wording choices in a Claude Cowork recap prompt address these problems. Asking for "what worked, what didn't, and what we change" makes the analysis end in a recommendation rather than a table, with the data behind it. Setting a length limit such as "top three movers" keeps the Slack post short enough that the team actually reads it.

Sofia points Cowork at her folder of exports and includes both phrases. She asks it to "build the recap deck: what worked, what didn't, and what we change next time" and to "post a digest to the team Slack with the top three movers."